**Valid targets for `path` on `EnterWorktree`**

The `path` input of `EnterWorktree`, a TypeScript Agent SDK tool, switches into an existing git worktree. The allowed targets depend on where the session is.

- On first entry, the target must be a registered worktree of the current repository. In a multi-repo workspace, a registered worktree of a repository nested inside the current one also qualifies.
- From within a worktree session, the target must be under `.claude/worktrees/` of the session's repository.

```typescript
type EnterWorktreeInput = {
  name?: string;
  path?: string;
};
```